Before a comic book store's new issue synopses go live, its developer wants a quick terminal readout from the finished bulk job: one line per successful synopsis, showing which issue it belongs to and why Claude's response ended.

A short loop over the Message Batches API results produces it. In the Claude PHP SDK, `resultsStream()` yields the entries, `result->type` identifies the successful ones, and the message's `stopReason` holds the stop reason:

```php
foreach ($client->messages->batches->resultsStream($batch->id) as $entry) {
    if ($entry->result->type === 'succeeded') {
        echo $entry->customID, ': ', $entry->result->message->stopReason, "\n";
    }
}
```

Entries typed `'errored'`, `'canceled'` or `'expired'` are skipped by the condition and print nothing. The lines may not follow the order in which the issues were submitted, since batch results arrive in any order, so the `customID` at the start of each line is what names the issue.